A data analyst, Wen, asks her Ruby chatbot a sprawling question and receives a partial answer that ends with an odd bracketed line. She wonders whether something crashed. The program is the Ruby client from the Model Context Protocol (MCP) "Build an MCP client" tutorial, and the line reads:

```
[Stopped after 10 tool-use turns]
```

It means that Claude kept asking for tools, so the client stopped at its limit, the `MAX_TOOL_TURNS` constant, and returned the text collected so far. A tool-use turn is one round in which Claude requests tools, the client runs them through the MCP server, and the results go back. The cap exists so that one query cannot loop indefinitely. The tools requested in Claude's last response were not run, so Wen should read the text above the notice as unfinished.